**How many different plugins are behind one label?**

Noor administers Claude Code at a university computing lab. Her director wants to know how many different outside plugins researchers run. Her telemetry dashboard groups by plugin name and shows one large bar labeled `third-party`, which could be two plugins or fifty.

That label is Claude Code's default redaction. On the OpenTelemetry event `claude_code.plugin_loaded`, emitted once per enabled plugin at session start, plugins that are neither built in nor from official-tier marketplaces report `plugin.name` and `marketplace.name` as `third-party`.

The same event has a `plugin_id_hash` attribute, which still identifies each plugin by default. Noor counts the distinct `plugin_id_hash` values among the `third-party` rows and gets the number of distinct third-party plugins with no settings change. For real names she would set `OTEL_LOG_TOOL_DETAILS` to `1` on the exporting machines.